**Short version, please: how do I move memory from another AI service into Claude? My Settings show "Generate memory from chat history."**

That setting marks Claude's legacy memory experience, where the import has three steps:

1. In your current AI service, send a prompt asking it to export everything it remembers about you. Anthropic provides a recommended prompt for this.
2. Open the import flow in Claude, on the web or Claude Desktop.
3. Paste the exported text into the text box and click "Add to memory."

Enterprise plans on the legacy experience can't import memory at present. Imports are also experimental, so Claude may not incorporate everything you paste.